**Verity by Codacy: what's included?**

The Claude marketplace listing for the Verity by Codacy plugin, a pair programmer for coding agents, names six components: `analyze`, `feedback`, `init`, `insights`, `learn` and `memory`. In brief, `init` sets Verity up in a project, and `analyze` runs an independent AI review of the current change on demand. `insights` reports project quality metrics from accumulated run data. `learn` views and manages the project knowledge that Verity has gathered, while `memory` works with the project knowledge graph at `.verity/memory/`. The remaining one, `feedback`, sends the user's feedback about Verity to the Verity team.